People who sign in to Google Cloud's Agent Platform with a service account key should check that the environment variable `GOOGLE_APPLICATION_CREDENTIALS` references a valid key. Those relying on application default credentials sign in again, either through `gcloud auth application-default login` or through the configured `gcpAuthRefresh` command that the message names, and then resend the request. These are the two direct fixes for the Claude Code error `Google Cloud credentials expired or invalid`. Environment-managed credentials call for a retry or your administrator instead, and setting `CLAUDE_CODE_USE_ANTHROPIC_GOOGLE_CLOUD` means different steps apply.